**Questions and answers about `/create-docker-mcp-tunnel`**

*Where does this command come from?*

It belongs to MCP Tunnels, a plugin that the Claude marketplace lists at claude.com/marketplace/plugins/mcp-tunnels.

*What is the MCP Tunnels plugin for?*

Its listing states the purpose in one sentence: "Connect Claude to a private MCP server through an Anthropic MCP tunnel." The server being reached is a private one, and the Anthropic MCP tunnel is the route by which Claude is connected to it.

*What happens when the command is used?*

The command drives the Docker Compose quickstart for an Anthropic MCP tunnel. It does so end to end, which means that the whole quickstart is within its scope.

*Which pieces does that quickstart include?*

There are four named pieces. Certificates and proxy config are the first two, cloudflared is the third, and the fourth is a sample server that the listing describes as verifiable.

*Does the quickstart come with a server?*

It covers a sample server. That sample is one of the pieces that `/create-docker-mcp-tunnel` drives, alongside cloudflared, the proxy config and the certificates.

*Who would reach for this plugin?*

MCP Tunnels fits someone who wants Claude connected to a private MCP server over an Anthropic MCP tunnel and who wants one command to take the Docker Compose quickstart through all four pieces.